**Q: Only employees have push rights on our repo, so outsiders have no way to slip a skill into our agent. Correct?**

Not quite. In Claude Managed Agents (beta), anyone whose changes get committed to a mounted GitHub repository can add or alter a skill, meaning a set of agent instructions under `.claude/skills`. That covers an external pull request that one of your employees merges, a compromised dependency, and any contributor.

The platform loads the new or modified skill at session start without reviewing it, and session tools such as `bash` and `web_fetch` give those instructions real reach. Mount only repositories you trust, and check `.claude/skills` first when a repository takes outside contributions.